**The inference provider and the features it affects**

The inference provider of a self-hosted Claude Managed Agents server is where its model calls go: the Claude API, a cloud provider or a model gateway that you run. Two behaviors follow from this setting. A `url` source for an image or document in a user message loads only if the server calls the Claude API with no model gateway; in other setups the model gets just the URL. And when the server uses a model gateway, or Amazon Bedrock in AWS GovCloud, create sessions without async tools.